**What's paid-media-analyst for?**

Within Windsor.ai for Paid Media, the Claude marketplace plugin made by Windsor.ai, `paid-media-analyst` is a paid media analyst for one business or one client in Windsor.ai. It is meant for multi-step performance work across that business's ad platforms, including Google Ads, Meta Ads, TikTok Ads, LinkedIn Ads, Microsoft Ads and Amazon Ads. Its scope is many platforms for a single business or client. When the same review has to cover many clients or brands at once, the plugin provides `portfolio-analyst`.